Three delivery decisions face a team adapting the court docket monitor in Anthropic's anthropics/claude-for-legal repository. Someone has to be chosen to receive critical flags. A destination is needed for the narrative report, with Slack, email and a matter management workspace as the named options. The file `./out/deadlines.yaml` has to be wired into the docketing system that ingests it. The README for the `docket-watcher` managed-agent template lists this under the step "Wire delivery" and leaves the choices to the team.